**I thought each Claude Code project was sealed off. Do I have to copy decisions from my backend project to my mobile project by hand?**

No. In Claude Code Projects (public beta), Claude in one project can send a message to Claude in another project of yours. It can use this to relay a decision, ask a question, or hand work over.

Availability depends on your plan. Messages between projects are available on Pro, Max, and Ultra. On Team and Enterprise plans, an Owner first has to turn on the **Messages between projects** setting under **Organization settings > Projects**, at claude.ai/admin-settings/projects. Once it's available, tell Claude in the project conversation what to send and which project should receive it.